Money and request volume are restricted separately on the Claude API. A ceiling on monthly cost is known as a spend limit, while a ceiling on request count within a set period is known as a rate limit. Control also comes from two directions: the API enforces its service-configured limits across the whole organization, and the organization may add workspace limits of its choosing, called user-configurable limits.